Tracking the current matter needs no dedicated state file in the Privacy Counsel Plugin (privacy-legal) of Anthropic's claude-for-legal repository. One line in the practice profile does it. Running `/privacy-legal:matter-workspace switch <slug>` rewrites that line with the matter's slug, while `/privacy-legal:matter-workspace none` sets it to `none — practice-level context only`. The line in question is `Active matter:`, found under the heading `## Matter workspaces` in the practice-level CLAUDE.md, and the matter-workspace skill treats it as the single source of truth.